**Q: Zoom API returns 4711 when I try to create a meeting. My token works fine for reads. What's wrong?**

Error 4711 is a scope mismatch: the token's scopes don't include the one the endpoint requires. The OAuth skill of the partner-built Zoom plugin, in Anthropic's knowledge-work-plugins repository, illustrates it with a similar case:

```javascript
// Token has: meeting:read
// API requires: meeting:write
await axios.post('https://api.zoom.us/v2/users/me/meetings', {...}, {
  headers: { Authorization: `Bearer ${token}` }
});
// Error 4711: Insufficient scope
```

The fix depends on the app type. For S2S OAuth or Chatbot apps, add the required scope in Zoom Marketplace. For User OAuth or Device Flow, request it in the authorization URL. After that, re-authorize the user so the new scopes are granted.